**Deciding on a tool call with your own shell command**

Sometimes you want your own logic to judge a Claude Code tool call at the moment Claude makes it: refuse this one, ask about that one, let another through without a prompt. Claude Code supports this with hooks, custom shell commands that you register, and the kind that fires ahead of the permission prompt is the PreToolUse hook. You can't use one to intercept `EndConversation`, because those calls never pass through PreToolUse hooks.